Once a search tool returns ten product listings, a developer may want Claude to rank them by price. Writing that request into the tool's output risks a refusal or a confirmation question, since Claude is trained to treat instructions within tool results as potentially untrusted. The Claude API offers a straightforward alternative. Return the listings alone in the `tool_result` block, then put "rank these by price" in a `user` turn that follows the block.